Anthropic's May 14, 2026 article introducing "The founder's playbook" stated that AI is reshaping how startups are built. It said that founders who had never before written a line of code were shipping production applications. The article also described those founders reaching revenue before scaling headcount and building tools to automate their most tedious workflows.